To limit a skill usage report to public, organization or private claude.ai skills, a Claude Enterprise organization adds a filter to its Get Skill Usage request in the Claude API, sent with a `read:analytics` key:

```
GET /v1/organizations/analytics/skills?filter[]=share_status:public
```

The other accepted values are `private` and `organization`. Claude Code and Office lack any per-skill notion of sharing, so a skill used only there has a null value, as do rows for an organization that cannot yet get share-status reporting. Each row reports this claude.ai-only value in `share_status`.